`unknown_tag_key` is a project tag error in the Claude API's beta, and it carries HTTP status 400. It means that a key in `tags` does not exactly match the name of one of the organization's tag keys. The comparison is case-sensitive, so upper-case and lower-case letters have to agree with the tag key's name.

```
error_code: "unknown_tag_key"
details: BetaUnknownTagKeyErrorDetails
```